**`ValueError` on long non-streaming requests (Anthropic Python SDK)**

`ValueError` is what the Anthropic Python SDK raises when it expects a non-streaming Claude API request to take longer than approximately 10 minutes. There are two ways to disable this error. One is to pass `stream=True`. The other is to override the `timeout` option, either on the client or on the individual request.

```python
from anthropic import Anthropic

client = Anthropic()

stream = client.messages.create(
    max_tokens=1024,
    messages=[{"role": "user", "content": "Hello, Claude"}],
    model="claude-opus-5-6",
    stream=True,
)
```